**Q: My app answers questions about uploaded documents, but users keep asking "where did that come from?" Does the Claude API have anything built in for this?**

Yes. The Claude API has a feature called citations that addresses this need. When Claude answers a question about documents you supply, citations lets it return detailed references to the source material that supports the answer. People using your LLM-powered application can then trace a statement back to its origin and verify it themselves. You turn it on per document by including `"citations": {"enabled": True}` in the document content block (shown here in Python syntax). The response then carries structured citation data alongside Claude's text.